**No error does not mean a finished Claude reply (Python)**

A streamed Messages API reply can arrive without any exception and still be unusable as it stands. It may be incomplete, or Claude may have declined, in which case the text has to be thrown away and removed from the user's screen. A Python app tells these cases apart through `stop_reason` on the final message: `"end_turn"` is finished, other values are incomplete, and `"refusal"` calls for discarding. Below, `partial` is the streamed text.

```python
final = stream.get_final_message()  # inside the with block

# When no interruption occurred:
if final.stop_reason != "end_turn":
    print(f"\n[incomplete: {final.stop_reason}]")
refused = final.stop_reason == "refusal"
reply = "" if refused else partial
```